# How to point Claude Code's `/code-review` at specific changes

`/code-review` (alias `/review`) is the Claude Code prompt command that has Claude look for correctness bugs and report them in your conversation. These steps control what it looks at.

**1. Decide whether the default is enough.** Typed alone, the command covers your branch's commits that are ahead of the default branch on your `origin` remote, together with uncommitted changes to tracked files. Three situations can alter which commits are included: a branch stacked with Graphite or git-town, Claude Opus 5 at `medium` or `high` effort, and a fork with a remote named `upstream`.

**2. Pick a target if you need something else.** A target is text that Claude receives as the thing to review. It can be a pull request number, a branch name, a file path, or a Git revision range.

```text
/code-review HEAD~15..HEAD
/code-review main...my-feature
/code-review abc1234^..abc1234
/code-review 1234
/code-review src/auth
```

In order, these review your last 15 commits, one branch against another, the single commit whose hash is `abc1234`, pull request 1234, and a file or directory path. The `main...my-feature` form is also the way to review a whole branch.

**3. Put the target last.** It goes after the effort level, which trades coverage for confidence, and after any flags:

```text
/code-review high --fix src/auth
```

**4. Treat `ultra` as an exception.** When you pass `ultra`, Claude Code reads the target text differently, so do not assume that the examples above behave the same way with it.